# Why Draining is not the finish line for an EFS bucket

With customer-owned storage in Enterprise Frontier Safeguards (EFS, in beta), Anthropic writes a workspace's Sealed Safety Data to a bucket in your cloud account. Anthropic's record of that bucket, the External Storage, changes to `draining` in the Admin API (**Draining** in the Claude Console) after the last workspace is detached. The label is a poor signal for what to do next, because it can show early and carries no end date.

Direct observation is the dependable check. On Google Cloud, send test requests without sensitive data from each workspace, and repeat this listing with your own bucket name and organization ID until nothing new appears:

```bash
gcloud storage ls --recursive --long gs://acme-claude-retention/8a3f2c1e-5b7d-4e9a-a1c6-2f4e8d0b7c35/safeguards-data/slab/
```

A quiet bucket still isn't ready for Anthropic's access to be removed. Anthropic continues to read stored data and to delete expired data after writing ends. Its grants therefore stay until your Anthropic account team confirms that Anthropic has stopped using the bucket.

Before that conversation, stop every pipeline that applies the Terraform setup file. A later `terraform apply` would recreate the grants that you remove.

Disabling the bucket's encryption key is no substitute for removing the grants. Anthropic's accounts can list and delete objects even with the key disabled, so their access continues.

The order that protects against data loss is fixed: take all workspaces off the bucket, watch until objects stop arriving, and then stop pipelines, wait for confirmation and remove only Anthropic's grants.